Web fetch, the Claude feature that retrieves a page from a URL when "Web search" is on, can be costly on a free Claude account. If the user supplies a direct link to a long article or document and asks for analysis or a summary, the entire article is retrieved into Claude's context window. That can consume a significant portion of the usage limit, especially for lengthy content. Summarizing a 10,000-word article, for example, takes substantially more of the context window than a regular web search query does.